Two Claude Code worktree refusal endings, `the protected checkout <path> has a .git entry that could not be examined` and `has git metadata that could not be resolved`, point to the main checkout's git metadata rather than the worktree's. The worktree is the separate checkout for a session or subagent, and you shouldn't delete it. Ignore the message's trailing advice to recreate it, which doesn't apply to these two endings. Repair the main checkout, for example a permissions problem or a git `dubious ownership` refusal on its `.git`, and retry.